**Repository attachment lasts as long as the session**

Repository attachment in Claude Managed Agents (beta) is tied to the session: every GitHub repository passed in `resources` at creation remains mounted for the lifetime of that session. A running session lets the developer list these repositories and rotate their authorization tokens, but not add one, remove one or swap one for another. A different selection of repositories requires creating a new session with the desired `github_repository` entries.